At an e-commerce company, developers start Claude Code tasks that run away from their laptops. The engineer who maintains the session archive queries for cloud-hosted sessions and finds a few of these tasks, while most are missing.

These tasks are Claude Code cloud sessions, which execute on cloud infrastructure instead of the user's machine. The Claude Compliance API generally leaves them out. Its remote session endpoints, which list sessions in the cloud and return their transcripts, include a Claude Code cloud session under a single condition: the session belongs to a project in the new projects experience.

That rule explains the partial results. The sessions that appeared belong to such a project, and a Claude Code cloud session outside one is not returned. The archive should describe its coverage in those terms. Like the other content endpoints, the remote session endpoints serve Claude Enterprise data only.